**What Anthropic's model catalog does and does not decide**

Anthropic's model catalog, which Claude Desktop on 3P (third-party) fetches under `modelCatalogEnabled` (since version 2.110.0) for picker names, descriptions and effort options, never changes which models people can use. It does play a part in choosing the default model in one situation. On the Claude API, also on AWS or Google Cloud, when no `inferenceModels` list is set, the catalog names the default model. If `modelCatalogEnabled` is off, the copy bundled with the app names it.